Bundle credentials are the Claude Tag feature that gives Claude, working from Slack, a way into an outside service protected by an API key, a password or a private key. Each credential lives on a Bundle, and every Bundle has an ID starting with `capp_`. Claude uses the credential in those Slack channels or workspaces where the Bundle is attached. Programmatic management goes through the Claude Tag API, a beta limited to Claude Enterprise organizations.